A language-tutoring service ran a summer pilot in which an agent posted lesson reminders to each tutor's Slack. The pilot has ended, and the developer's cleanup script needs a step that retires the container holding each tutor's login. In Claude Managed Agents (beta), that container is a vault: it stores credentials for MCP servers, the external tool servers an agent calls, and sessions attach it through `vaultIDs`. The Anthropic PHP SDK archives a vault with one call that takes the vault's ID as a positional argument.

```php
$client->beta->vaults->archive($vault->id);
```

The method sits on `$client->beta->vaults` itself, next to `create`. The ID is the `vlt_`-prefixed value, such as `vlt_01ABC...`, that `$client->beta->vaults->create` returned when the tutor's vault was set up, so the script makes one call per tutor's vault ID.